**California's SITeS program and Claude**

The Statewide IT Shared Services (SITeS) program is run under the California Department of Technology (CDT) and offers a way to buy Anthropic's Claude. California state entities and local governments, including cities and counties, can purchase through it under agreement STP-GENAI-26-ANTHROPIC, with the applicable discounts. CDT administers the contract. It also owns eligibility determinations for the agreement.